**Passing a version, betas and a workspace ID when adding a session file**

An API version, a list of betas and a workspace ID can each travel as a header on the Claude API request that attaches a file to a Managed Agents session. The version is a string in `anthropic-version`, the betas form an array of `AnthropicBeta` values in `anthropic-beta`, and the workspace ID is a string in `anthropic-workspace-id`. None of the three is declared as required by the beta endpoint that accepts them, Add Session Resource (`POST /v1/sessions/{session_id}/resources`).